**What to mention on the access request**

Organizations filling in the request at https://claude.com/form/workload-authorization-grants should name their identity provider if they plan to use it to govern which agents receive access. Doing so is how they get the integration details. The request is for workload authorization grants in Claude Managed Agents, which are in beta, and identity-provider control of agent access is in beta too.